**Q: My TypeScript agent built on the Claude Agent SDK sometimes wants to ask the user something. Where do those questions show up?**

They arrive in the `canUseTool` callback that you pass in the `query()` options. That callback also receives tool approval requests, so check the tool name. A clarifying question has the name `"AskUserQuestion"`, and you can hand it to a function of your own, here `handleAskUserQuestion`, that shows the questions and collects the answers:

```typescript
canUseTool: async (toolName, input) => {
  if (toolName === "AskUserQuestion") {
    return handleAskUserQuestion(input);
  }
  return { behavior: "allow", updatedInput: input };
}
```

The last line auto-approves every other tool call that reaches the callback, such as `Bash` or `Write`. That shortcut is there only to keep the example short. Where you want the user to decide, prompt them at that point and return allow or deny.